A coding agent on the Claude API loops all afternoon, and each turn finishes generating in about 30 seconds. Because sessions last for hours, its developer set the stored prompt to last an hour, just to be safe. The bill for cache writes went up and nothing else changed.

Session length is the wrong measure for Claude's prompt caching. When requests sharing a prefix start less than 5 minutes apart, each one refreshes the entry's timer, so a 5-minute entry stays warm indefinitely. This holds for continuous traffic and for agent loops whose turns generate in well under 5 minutes.

For such traffic the default 5-minute lifetime (TTL) is strictly cheaper. Its writes cost 1.25× the base input price, while 1-hour writes cost 2× and add no benefit. The fix is to drop the `ttl` field:

```json
"cache_control": {"type": "ephemeral"}
```